A procurement specialist is reading the contract for an AI writing tool that her company plans to embed in its product. One clause lets the supplier train on whatever is typed into it, and she asks whether a launch review would raise this.

It is one of three common findings in the AI governance category of the Eight-Category Launch Review Framework, part of Anthropic's `product-legal` plugin (anthropics/claude-for-legal):

- The use case is not in the AI registry.
- Vendor AI terms permit training on inputs.
- Automated decision-making lacks a human-in-the-loop design where one may be required.

Her clause matches the second, which connects to the category's question "Have vendor AI terms been reviewed?" The third finding is conditional: the framework says a human in the loop *may* be required, and it directs research into the AI governance regimes for the users' jurisdictions and the use case type.